A QA lead named Tomás is tired of rewriting test scripts whenever his team's phone app changes a screen. He has also maintained a pipeline that analyzes images of the screen, and he would like to avoid building another one.

The Claude marketplace listing for Android-MCP, an open-source MCP server for Android, speaks to both complaints. It says the tool lets LLM agents, meaning agents driven by large language models, perform real-world tasks such as "app navigation, UI interaction and automated QA testing". According to the listing, they do this without relying on traditional computer-vision pipelines or preprogrammed scripts. For Tomás, the relevant task is automated QA testing: an agent connected through Android-MCP moves through the app and interacts with its interface, and by the listing's account neither a fixed script nor a traditional vision pipeline is what it depends on.